**Knowing when a refusal retry can carry the partial content**

After a refusal, a client of Claude's beta Messages API may retry with a `fallback_credit_token` (the code refunding the cache-miss cost on the fallback model) and append the refused `content` as one `assistant` message. Before appending, drop unpaired `tool_use` blocks and strip trailing whitespace from the final text block. The signal to use this form is `stop_details.fallback_has_prefill_claim` equal to `true`, a field set only alongside a token. A 400 can still occur, and the fallback then is the original body with the token attached.